**I'm building a report on auto-reload for prepaid usage credits. Which compliance events do I pull, and do they tell me the new amounts?**

Pull three activity types from the Claude Compliance API's `GET /v1/compliance/activities` endpoint:

- `prepaid_extra_usage_auto_reload_enabled`: prepaid usage credit auto-reload was turned on.
- `prepaid_extra_usage_auto_reload_disabled`: it was turned off.
- `prepaid_extra_usage_auto_reload_settings_updated`: its settings were updated.

None of them tells you the amounts. Their schemas list only the common fields: `type`, `actor`, `id`, `created_at`, `organization_id` and `organization_uuid`. Don't confuse them with `prepaid_auto_recharge_updated`, a separate type for API prepaid organizations' auto-recharge settings, which can carry `target_amount` and `threshold_amount`. For usage credit auto-reload, your report can show that a change happened and its actor, but not the figures.